A duplicated user message is the result of resending after a failure when the thread had already kept that message. This can happen on a message thread, the beta server-side conversation in the Anthropic Ruby SDK, after a failed `send_message` or `stream`. Where the message was kept, retry with an empty call:

```ruby
reply = thread.send_message
```

Where it was not kept, repeat the original call as it was. To tell the two cases apart, note the length before the call and check afterwards whether it grew; the list to measure is `thread.messages`.